# Contract redlining in Claude Cowork and the Commercial Legal plugin

Contract redlining is a Legal workflow for Claude Cowork that Claude Academy lists at 15 minutes. Claude reads an incoming agreement, such as a master services agreement (MSA), one clause at a time and compares it with the team's contract playbook, the document that sets out the team's standard positions. Each clause receives a green, yellow or red rating, and Claude drafts redlines, meaning proposed edits, that can go back to the counterparty.

The Commercial Legal plugin is built for this kind of work. It is one of twelve practice-area plugins for legal teams. It reviews vendor agreements, NDAs and SaaS subscriptions against either a sales-side or a purchasing-side playbook. It also tracks renewals and cancel-by deadlines before they are missed, sends escalations to the right approver, and turns reviews into summaries for business stakeholders.

Three of its skills cover different stages:

- **/cold-start-interview** interviews you to learn your commercial contracts practice and writes the team practice profile.
- **/review** walks a vendor agreement, NDA or SaaS subscription against the playbook, flags the deviations and drafts the redlines.
- **/escalation-flagger** takes a contract issue, routes it to the right approver according to the escalation matrix in the practice profile, and drafts the ask.

The first and third skills are linked through the practice profile, since /cold-start-interview writes the profile and /escalation-flagger follows the escalation matrix in it.

Installing the plugin is optional. Where an admin manages plugins and Commercial Legal isn't available yet, you can skip it and run the review with a plain prompt that asks for clause-by-clause ratings against your playbook.